A thread in message threads, Anthropic's Messages API feature for sending only new messages each turn, has a limited lifetime. It expires 5 minutes after its last request. Once that happens, the client resends the full conversation, and doing so starts a new thread. The 5 minutes are counted from the most recent request, not from the one that opened the thread.